**Q: How do I make a new federation rule through the Claude API, and how do I see the ones my org already has?**

Both operations use one path, and the HTTP method decides which one you get:

```
POST /v1/organizations/federation_rules
GET  /v1/organizations/federation_rules
```

Sending **POST** creates a federation rule, while **GET** lists your organization's federation rules. For either call, authenticate with an OAuth access token that has the `org:admin` scope, which comes from `ant auth login --scope org:admin` or from a workload identity federation rule. Admin API keys are not accepted on these two endpoints, including the list call.